**Q: When exactly does Claude for iOS look at Apple Health data?**

Two conditions must both hold: you ask a question that requires health information, and you have granted permission. Permission is always required for Health, and Claude requests access to specific health data categories when they are needed. The data it can read covers activity, workouts, vital signs, body measurements, sleep, and nutrition. A prompt like "Show me my sleep patterns over the past two weeks" is the kind of question that calls for it. Health features are in beta, require a Pro, Max, or Ultra plan, and are limited to users in the US. Claude can read Apple Health data but cannot write or modify entries. It is not a medical device and cannot provide medical guidance, so always consult a licensed professional.